`.claude/skills/steward/SKILL.md` lists the bots whose pull requests Claude's PR Steward can work on in a github.com repository, and it can set a spending limit for each of those pull requests. This example, placed on the default branch, lists `renovate[bot]` through `bot_authors` and sets the limit to $10 through `max_usd_per_pr`. The front matter has to start on the first line.

```markdown
---
name: steward
description: House rules for PR Steward in this repository
user-invocable: false
disable-model-invocation: true
steward:
  bot_authors: ["bot:renovate"]
  max_usd_per_pr: 10
---
```